**I've looked through the Activity Feed event and the proof responses and can't find a leaf version field anywhere. Am I missing it?**

You aren't missing anything. For the Access Transparency transparency log (beta) in the Claude Compliance API, neither the Activity Feed nor the proof endpoints report a leaf's version. The only place it shows is the leaf's own bytes, whose first byte is the version. You can read those in an entry bundle, a run of consecutive leaf entries served at `GET /v1/compliance/transparency_log/tile/entries/{index}`.

Verifying an event doesn't require that lookup. The rebuild rule picks the candidates for you: build the entry under each version whose fields include every optional field the event has as a string, and see whether the inclusion proof matches one of the resulting leaf hashes.